In the Claude on-call setup that Anthropic's Continuous Integration (CI) team uses for CI/CD failures, lessons.md is a markdown log of resolved incidents, recording what happened, the root cause, the fix and the gotcha worth remembering. Sachin Malhotra's article of August 18, 2026 explains that entries do not always stay in the log. When the same pattern appears enough times, the team promotes it into the investigation skill itself, the set of instructions that guides Claude's orchestrator and executor agents during triage.